**Checking how an organization serves Claude Code managed settings**

An administrator at a Claude Enterprise organization may need to know which mode governs Claude Code managed settings and in what order RBAC Groups take precedence. One read request answers both questions: `GET /v1/organizations/claude_code/managed_settings/configuration`, the Claude API endpoint named Get Claude Code Managed Settings Configuration. Organizations outside Claude Enterprise have no access to it, because the Claude Code Managed Settings API that contains it is a beta limited to Claude Enterprise.